Message Batches API requests, Sessions API requests, Messages API requests, and token usage do not force a choice between the OpenTelemetry options on Claude Platform. A developer who needs only those four things gets them from spans that the Anthropic SDK produces, from spans that the Claude API produces, or from the two combined. In other words, they are the shared ground of SDK tracing and API tracing.